For a VTT transcript of a recorded Zoom meeting, the file type to pick from a recordings response is `audio_transcript`; for M4A audio, it is `audio_only`. The meeting's chat transcript comes as `chat_file`, and the meeting timeline comes as `timeline`. These names appear in the table of recording files in the REST API recordings reference of the Zoom plugin for Claude, kept in the anthropics/knowledge-work-plugins GitHub repository.